**Q: My guess is that SK Telecom liked Claude because it sounds formal and businesslike, which seems safe for a telecom. Correct?**

It was the reverse. According to Anthropic's case study on SK Telecom (SKT), the other AI models were the ones that generated formal, detached responses. Claude, the case study says, demonstrated the cultural sensitivity needed for natural conversations across Korean regional dialects. Eric Davis, Head of AI Tech Collaboration Group at SKT, said, "Claude is more relatable and creative." The case study adds that this warmth and emotional intelligence proved especially valuable in Korean customer service, where cultural nuance and empathy are essential. The comparison comes from SKT's evaluation of multiple models, and the case study does not name a Claude model version.